**Company-issued certificate on an HTTPS MCP server**

Your MCP server uses `https://` with a certificate from the company's private certificate authority (CA), and you are routing to it through a Claude Enterprise MCP tunnel. Check whether you added that CA to the proxy's image. If so, it is handled like a public CA: set `upstream.tls.include_system_cas` to `true`. Otherwise, place the CA in a bundle without removing the CAs the bundle has now, mount the bundle in the proxy's container, and name it in `upstream.tls.ca_file`.